**Adding Claude for Intune in the Microsoft Intune admin center**

Claude for Intune, the managed Claude iOS app, is added for enrolled company-owned devices with these steps in the Microsoft Intune admin center:

1. Select "Apps".
2. Under Platforms, select "iOS/iPadOS".
3. Click "+ Create" and choose the App type "iOS store app".
4. Search for "Claude Intune" and select it.
5. In App Information, set Minimum operating system to iOS 18.
6. Under Assignments, add the groups that should get the app.
7. Review and create.